**Q: Our support folks keep asking finance about customers' subscriptions. If we hook Stripe up to Claude Tag, what does that actually get us?**

A: Once Stripe is connected to Claude Tag, Claude can answer billing and subscription questions, and it can do so in any channel where the Stripe connector is on. Your support team could put a subscription question to `@Claude` in such a channel. The channel condition matters, so check that the connector is on where people will ask. An admin adds it under **Organization settings > Claude Tag > Claude's connectors** and should pair it with the Stripe plugin from Anthropic's plugin marketplace, so that Claude knows how to call the Stripe API.